Engineering leaders who want data behind their AI tooling decisions need measurements of how Claude Code is used and what it costs. One complete setup for collecting them, built on OpenTelemetry metrics and extending from Prometheus configuration to automated reports, appears in the anthropics/claude-code-monitoring-guide repository on GitHub. Kashyap Coimbatore Murali wrote that walkthrough, and its title is "A quickstart to measuring the return on your Claude Code investment".